A medical director is sketching a development plan for a molecule that has never been approved and wants to learn from drugs that treated the same disease or worked the same way. The clinical-trial-protocol skill in Anthropic's anthropics/healthcare GitHub repository routes a new chemical entity to its NDA (New Drug Application) research track, Step 2B.3c.

On this track Claude is told to query both Drugs@FDA and ClinicalTrials.gov for precedents by condition and by mechanism of action. From approved trials it extracts Phase 1/2/3 study designs for similar indications, safety database size requirements, the number of pivotal trials required, and the primary and secondary endpoints common for the indication. It also gathers special population studies: pediatric, geriatric, and renal or hepatic impairment. The skill describes the protocols it produces as preliminary, not an official FDA or IRB determination.